Suppose a Go developer wants a Claude Managed Agents agent that triages bug reports with `claude-opus-5-6`. The label goes in as a plain string, while the system prompt needs the `anthropic.String` helper. The model name sits in the `ID` field of `anthropic.BetaManagedAgentsModelConfigParams`, and the tools are collected in a `[]anthropic.BetaAgentNewParamsToolUnion`. All four values belong to one struct, `anthropic.BetaAgentNewParams`, which the beta method `client.Beta.Agents.New` receives.

```go
agent, err := client.Beta.Agents.New(ctx, anthropic.BetaAgentNewParams{
    Name:   "Bug Triager",
    Model:  anthropic.BetaManagedAgentsModelConfigParams{ID: "claude-opus-5-6"},
    System: anthropic.String("You triage bug reports."),
    Tools:  triageTools, // []anthropic.BetaAgentNewParamsToolUnion
})
if err != nil {
    panic(err)
}
fmt.Println(agent.ID)
```